Path A is the name that the MongoDB Atlas cookbook for Claude Managed Agents (published June 22, 2026) gives to a host-side custom tool, in which your own process runs the MongoDB queries. It is one of three ways to wire the data path, and the recommended one: it is the lightest and keeps the credential fully host-side. The goal is that the MongoDB credential never enters the agent context, a cloud sandbox's environment, or a file the agent can read. Path B (in-sandbox pymongo, for self-hosted sandboxes only) and Path C (a self-hosted MongoDB MCP server) are the alternatives.